After reading his new tiered worksheets, a high school algebra teacher decides the numbers in the second problem are too large and asks Claude to change them. He wonders where that edit is supposed to land.

Under Anthropic's k12-lesson-differentiation skill, part of the k12-teacher-skills repository on GitHub, the change goes into `differentiation.json` first. That file is the common baseline from which the teacher plan and all three tier documents are made, and the skill says every later content change goes into it before anything else.

The skill also tells Claude never to re-type lesson content into a document from memory. The documents are made from the file so that the plan and the tiers cannot disagree, and for the algebra teacher this means the revised problem is written into `differentiation.json` ahead of any worksheet.